Stuck on a class name, the developer of a sports-league newsletter tool starts building a throwaway program that dumps every member of the Anthropic assembly. She wants certainty before touching her real C# code.

With the Anthropic C# SDK, writing `Program.cs` first and correcting it from compiler output is more efficient than running reflection or inspecting XML docs. She guesses from the SDK's naming pattern. Non-beta types such as `UserMessageParam` live in `Anthropic.Models.Messages`, beta equivalents such as `BetaUserMessageParam` live in `Anthropic.Models.Beta.Messages`, and properties are the PascalCase form of the Claude API's wire fields, so `stop_reason` becomes `response.StopReason`.

A wrong member name produces `error CS1061: 'X' does not contain a definition for 'Y'` in a few seconds. For a quick lookup of class and property names, this search is enough, though it will not surface snake_case wire names:

```bash
strings ~/.nuget/packages/anthropic/*/lib/*/Anthropic.dll | grep -i <term>
```